**Retrieval-Augmented Agents with Claude and LangChain v1: An Overview**

Retrieval-augmented generation (RAG) pairs a large language model (LLM) with a store of knowledge that it can draw on. The Claude Cookbook tutorial "Claude RAG agents with LangChain v1", written by James Briggs and published on March 14, 2024, builds such an agent in Python and gives each job to a different service. Claude is the LLM, Voyage AI produces the knowledge embeddings, and Pinecone powers retrieval. LangChain v1 supplies the agent framework.

The LangChain version matters. The tutorial uses the name LangChain v1 for the 0.1.x releases, and it reported that the preferred way of doing many things had changed since the 0.0.3xx releases, agents very much included. Initializing and using an agent had become generally clearer. Many abstractions remained, but developers could get closer to the agent logic itself and were encouraged to. The tutorial warned that the shift can confuse people at first, and added that the new logic can be much clearer once it is understood.

Before anything else, a RAG agent needs somewhere to pull knowledge from. Here that is v2 of the AI ArXiv dataset on Hugging Face Datasets. The tutorial works with the prechunked edition, `jamescalam/ai-arxiv2-chunks`, while the raw edition is published as `jamescalam/ai-arxiv2`.

Turning that data into a knowledge base takes two components:

1. **Embeddings**, which are learned vector representations of pieces of data. LangChain's `VoyageEmbeddings` class creates them with Voyage AI's embedding models, and those models need an API key.
2. **A vector database**, where the embeddings are stored and queried. Pinecone fills this role and also requires an API key, which is free.